A site reliability engineer sees two odd failures in a scheduled agent job. Sometimes it logs the failure neatly and then crashes anyway, and sometimes it dies without logging any outcome.

Both behaviors are expected from a single-shot `query()` call in the Claude Agent SDK. After yielding an error result, it throws in TypeScript and raises in Python, so her result branch has already run when the exception arrives. Connection or process failures produce no result message, which leaves the exception as the only signal. The loop belongs inside `try`/`catch` (TypeScript) or `try`/`except` (Python).

```typescript
import { query } from "@anthropic-ai/claude-agent-sdk";

try {
  for await (const message of query({ prompt: "Summarize this project" })) {
    if (message.type === "result") {
      console.log(`Outcome: ${message.subtype}`);
    }
  }
} catch (error) {
  console.log(`Session ended with an error: ${error}`);
}
```

Her alerting must not depend on a result message always appearing.